**Q: So here's a weird one. My MCP client got challenged for an extra scope, I re-authorized asking for just that scope, and now calls that worked five minutes ago are failing. What did I do wrong?**

Most likely you dropped the earlier permissions from your request. In the Model Context Protocol (MCP) authorization specification, version 2026-07-28, for HTTP-based transports, re-authorizing after a scope challenge is called the step-up authorization flow. During it, the client SHOULD request the scopes from the server's `WWW-Authenticate` challenge alongside any previously granted scopes. Combining the two avoids losing permissions needed for other operations. If your client already held `files:read`, for example, include `files:read` in the new authorization request together with the newly challenged scope.